**Our nightly job that pulls Claude API costs has run fine for ages, and now it fails with `too_many_report_groups`. What does that mean, and where do I go from here?**

It means that a day in your report has usage in more groups than the report can return. The legacy `GET /v1/organizations/cost_report` endpoint signals this with HTTP status 400 and `too_many_report_groups` as the value of `error.details.error_code` in the response body.

Read the error message itself, because it names the endpoint you should use instead. Don't confuse this code with `report_page_too_large`, another 400 from the same endpoint. That one means a page holds too much usage, and its remedy is a lower `limit` with paging.